The operations director of a machine shop sees a familiar vendor's name among an assistant's supported systems and assumes her own product from that vendor is covered. Her shop runs Infor CloudSuite Industrial. The Claude for Manufacturing plugin's ERP connector covers Oracle NetSuite and Infor M3, and the plugin states that Infor CloudSuite Industrial and Infor LN are different products from Infor M3. Neither of them is this connector. Both stay in the plugin's `custom-connector` registry. So the M3 calls and `M3_` tool names described in `shared/erp-connectors.md` do not apply to her system. The plugin's README adds that eleven of its twelve skills still work without connectors, running from a folder of scheduled CSV exports.